Rosa runs events for a trade association whose staff use Claude on a Team plan. A coworker sent her a ready-made workflow she no longer wants, and she has heard that the organization offers an approved one for venue briefs. Both are skills, which give Claude specialized knowledge and workflows.

On Team and Enterprise plans, a skill that a colleague shared directly can be switched off whenever Rosa likes, or deleted from her list altogether.

The approved one is an organization skill, so she installs it from the directory:

1. In Cowork, click "Customize" in the left sidebar. With the new look, the label is "Explore."
2. Click the "+" button to open the directory.
3. Open the Skills tab.
4. Find the skill and click "Install."